**Removing one saved login, not the whole container**

A houseplant-delivery service has a "disconnect" link that erases one saved login its agent uses for an outside tool. During code review, someone asks whether this call relies on the same permission as destroying the container that holds all the logins.

It does not. On Claude Models on Google Cloud (Anthropic managed), the container is a vault and each login is a credential. Changes to credentials all fall under the IAM permission `vaults.update`:

```
POST   /v1/vaults/{vault_id}/credentials
POST   /v1/vaults/{vault_id}/credentials/{credential_id}
DELETE /v1/vaults/{vault_id}/credentials/{credential_id}
```

These create, change and delete a credential, and the disconnect link uses the last one. `vaults.delete` applies solely to `DELETE /v1/vaults/{vault_id}`, and `vaults.create` solely to `POST /v1/vaults`. The link's backend needs `roles/claude.user` or `roles/claude.admin`, each of which holds all three permissions.